**Which endpoints a GovCloud Bedrock connection uses in Claude Code**

When an Amazon Bedrock connection in AWS GovCloud has no base URL set, and the organization is managed in Anthropic's Enterprise Admin Console, Claude Code uses the FIPS endpoints. That change came in version 2.1.336, dated December 3, 2026. The same version let console-managed organizations give a connection a base URL, whether the connection goes to Microsoft Foundry, Google Cloud's Agent Platform, Mantle or Amazon Bedrock.